Responding, asserting privilege and narrowing make up the discovery stance that Anthropic's litigation-legal plugin adopts for lawyers defending against claims. For these users a demand letter is something that arrives and gets triaged. Risk questions during setup turn to exposure, settlement authority and insurance coverage, including tender to an insurer where that applies, while reserves come up only if the user is in-house. The cold-start-interview skill in anthropics/claude-for-legal applies this calibration when the user's side is `defense`.